**Q: I figured deleting a scheduled task just stops future runs and the old sessions stay available in the Compliance API. Is that how it works?**

It isn't. When a user deletes a scheduled task, the sessions that its earlier runs started are deleted too. The Compliance API's remote session endpoints, which Claude Enterprise organizations use to read cloud runs of Cowork scheduled tasks, stop returning a session once it is deleted, and the API gives you no way to recover it.

You also get no notice. The Activity Feed records neither the deletion of the task nor the deletion of its sessions, so an alert built on the feed won't fire. Export any transcript that you must keep before the deletion happens.